# Running a Code session on another machine

Users of Claude Desktop on third-party (3P) who want a Code session to run somewhere other than their own device can't do so until an administrator has allowed hosts. That step is required because the inference credential can be sent to the host by a session. The feature that allowing hosts turns on is SSH remote sessions, part of Code, the app's embedded Claude Code interface.